**`items.skills` in the `anthropic_beta_agents` data source**

`items.skills` is the list of skills on each agent returned by `anthropic_beta_agents`, a data source in the Anthropic Terraform provider (public beta). Its type is Attributes List. Each entry in the list has two nested attributes, `anthropic` and `custom`, and both are read-only, like the rest of what the data source returns under `items`.

```text
items.skills  (Attributes List)
  anthropic  (Attributes)
  custom     (Attributes)
```